A background summarizer that writes its own short system prompt and drops the tool list gets no benefit from the main conversation's cache on the Claude API. Even one difference in `system`, `tools` or `model` means a total miss against the parent's cached prefix. The summarizer should take all three unchanged from the parent request and put its instruction to summarize at the very end. Compaction jobs and sub-agents that make their own call need identical treatment. Such side computations are called fork operations.